A ferry-booking chatbot gives Claude a weather lookup. The Rust developer is about to dig through the reply's content blocks, pick out Claude's requests and extract the city name from raw JSON.

Three helpers in the Anthropic Rust SDK (beta) do this work. `reply.tool_uses()` iterates over the tool calls, which are Claude's requests to run a function. `call.parse_input()?` yields a call's input as the Rust type, and `call.result(...)` builds the answer for that call.

```rust
#[derive(serde::Deserialize, schemars::JsonSchema)]
struct GetWeather {
    /// The city to look up
    city: String,
}

let results = reply
    .tool_uses()
    .map(|call| {
        let GetWeather { city } = call.parse_input()?;
        Ok(call.result(format!("It's sunny in {city}")))
    })
    .collect::<anthropic::Result<Vec<_>>>()?;
```

The `format!` line is a placeholder for the chatbot's real lookup, which receives `city` as a `String`.